Deploying an agent from scratch, then debugging and monitoring it live, is the sequence of work covered in one hands-on Code with Claude session. Participants do the debugging and monitoring in the developer console, and the production-ready agent they work on is built with Claude Managed Agents. That product gives the session its title, "Build a production-ready agent with Claude Managed Agents". A recording is linked from its listing on claude.com.